**Q: Someone switched teams. How do I move them from one Claude Enterprise group to another by API, and confirm who ended up where?**

Use the Admin API's group member endpoints, which sit under each group's path:

```
GET    /v1/organizations/rbac_groups/{rbac_group_id}/members
POST   /v1/organizations/rbac_groups/{rbac_group_id}/members
DELETE /v1/organizations/rbac_groups/{rbac_group_id}/members/{user_id}
```

Send the `POST` with the new group's ID in the path to add the person. Send the `DELETE` with the old group's ID and the person's `user_id` to take them out of that group. A `GET` on either group's `/members` path then shows its membership.

Groups are a Claude Enterprise (claude.ai) feature of the Admin API and aren't available to Claude Console organizations. Your Enterprise Admin API key needs `write:rbac_groups` for the changes and `read:rbac_groups` for the check.